**A tilde that the shell understands and Python code doesn't pass on**

A developer building an invoice-layout agent tests on a MacBook and deploys to a Linux server. On the Mac she made a folder in her home directory and typed its path with a tilde into her code, and it isn't resolving to that folder.

A self-hosted worker for Claude Managed Agents (beta) needs its working directory to exist before it starts. On the new Linux host, she creates `/workspace` and gives the worker's user write access. On macOS, `mkdir` can't create `/workspace` because the root volume is read-only, so `~/workspace` is the right substitute.

The mistake is the tilde: the SDK doesn't expand `~`. She prints the full path:

```bash
echo ~/workspace
```

That output goes wherever `/workspace` would have gone, such as the `workdir` argument of the Python SDK's `EnvironmentWorker`.